**Q: I have several hooks configured and I'm debugging them. Is there a setting in the TypeScript Agent SDK that tells my code when any hook starts, makes progress or answers?**

Use `includeHookEvents`. Version 0.2.89 of the Claude Agent SDK for TypeScript added this option to enable hook lifecycle messages for all hook event types. Three messages are covered:

- `hook_started`
- `hook_progress`
- `hook_response`

They are called lifecycle messages because they follow a hook from its start, through progress, to its response. Since the option applies across all hook event types, you don't enable it per event. Turn it on, then handle those three names in your message-processing code. It requires version 0.2.89 or later.